**Q: Approved blood pressure drugs, property predictions, side effect patterns. Which tools do I point Claude at?**

Use the OpenFDA and ADMET-AI tools in ToolUniverse, which connects to Claude as a desktop extension in the Claude Desktop App. ADMET-AI supplies drug property prediction models. In this workflow Claude queries FDA drug databases for approved medications, calculates molecular descriptors and properties, and predicts pharmacokinetic profiles. It also analyzes structure-activity relationships and identifies potential drug repurposing opportunities. You can name both tools in the prompt:

```
Using ToolUniverse's OpenFDA and ADMET-AI tools, analyze the molecular properties of FDA-approved drugs for hypertension, predict their ADMET profiles, and identify potential side effect patterns.
```